A preflight checklist is recommended but not required for the Video SDK Windows skill of the partner-built Zoom plugin for Claude, found in anthropics/knowledge-work-plugins on GitHub. That checklist, kept in `RUNBOOK.md`, counts as an operational convention rather than a mandatory skill file. Anyone looking for the file that serves as the skill's entrypoint should open a different one, which the runbook's own standard note identifies as `SKILL.md`.